A startup CTO wired customer complaints straight to AI tools that write code, expecting faster releases. Instead, more changes pile up and ship dates move later.

Asana saw the same result, according to Anthropic's September 29, 2026 article on the company. When Asana ran automated coding loops on its own product, its cycle times and releases slipped because cycles were getting bloated by automatically generated changes. The loop, now common at software companies, gathers customer feedback from various channels, synthesizes it, and triggers coding agents to turn it into pull requests (PRs).

Chief Product Officer Arnab Bose located the constraint elsewhere. "Code generation is now no longer the bottleneck," he said. "The bottleneck is around planning, decision-making, and refinement." Asana's engineering organization now manages the loop with Command by Asana, where people decide which agent-gathered tickets enter a cycle.